**Workload authorization grants in self-hosted Claude Managed Agents**

Workload authorization grants are signed tokens that a self-hosted Claude Managed Agents deployment produces on behalf of its agents. The deployment trades each grant at an OAuth authorization server and receives an access token for an MCP (Model Context Protocol) server. Two parties prepare for this flow: the authorization server's administrator configures trust in the deployment, and the MCP server's owner configures metadata and token validation.